Suppose a conversation began on a model or a setting that produced no reasoning, and it now continues on the Claude API with thinking in use. The older assistant messages lack thinking blocks, and they can be sent as they are. With adaptive thinking, an assistant message that has no thinking block counts as valid, including one from such non-thinking history.